**Q: Settings in the Admin Console now say things like "Allow tasks" and "Task retention period." Do I have to rename keys in our managed configuration to match?**

No, your keys stay as they are. In Claude Desktop v19.28495.1 (2026-12-15), for third-party (3P) deployments, the names of some settings changed in three places: the app, the Setup window, and the Admin Console. Those settings now speak of tasks, with Allow tasks and Task retention period as two examples. The configuration keys behind them kept their names, so this renaming doesn't call for any edit to your configuration. The things worth revising are internal instructions that refer to those settings by their earlier on-screen names.